**Server-side `fallbacks` together with Claude async tools**

`fallbacks`, the server-side option, is a beta feature, so a request that uses it goes through `client.beta.messages.create` with that feature's beta header. This holds when the same request uses async tools, which answer a slow tool call with `status: "running"` and send the result later. The beta call and header are needed only for the beta feature. Async tools on the Messages API require neither, and a loop without beta features can keep calling `client.messages.create`.